# Worked example: one engineer, three Slack conversations with Claude Tag

Priya's company uses Claude Tag, the Slack integration in beta on Team and Enterprise plans. In one day she works with Claude in three places, and the identity, bill or access differs in each.

**Morning: a team channel.** Priya tags @Claude in her engineering channel and asks it to fix a bug in a connected repository. Because this is channel work, it is attributed to the organization's Claude identity, and the organization is billed. Claude's updates in the thread are posted by the Claude app in Slack. When the pull request appears, its author is the Claude GitHub App rather than Priya, and the commits show the same author. A reviewer who wonders why the change exists can follow the link back to the Slack thread that started it.

**Midday: a direct message.** She opens a private conversation with @Claude to think through a presentation. This work runs on Priya's own Claude account, and the charge goes to that account instead of to the organization.

**Afternoon: a channel with a Slack guest.** This channel has the **Allow Claude to respond to guests** setting on **Channel only**. Claude answers Priya's tag, but it runs with channel-only access while the guest is present. Had the setting been **Allow**, Claude would have replied with the full access configured for it, the same as in any other channel. Under **Restrict**, the default, it would have been blocked from the channel.

| Where | Runs under | Billed to |
|---|---|---|
| Channel tag | Organization's Claude identity | Organization |
| Direct message | Priya's own Claude account | Priya's own Claude account |